Before her company's engineers help build an official add-on for the Model Context Protocol (MCP), in-house counsel Anneke wants to know whether taking part locks them in. The company also sells a rival solution and licenses technology to other firms.

The antitrust terms in SEP-2133, the MCP extensions proposal created 2025-01-21, address this. Extension developers acknowledge that they may compete with other participants and have no obligation to implement any extension. They remain free to develop competing extensions and protocols, and they may license their technology to third parties, including for competing solutions. Status as an official extension creates no exclusive relationship.

If one of the engineers becomes an extension repository maintainer, that person acts in an individual capacity and uses their best technical judgment. SEP-2133 preserves the design as accepted, and protocol changes made after its finalization are not reflected in it.